**The `mcp-registry-publish` environment**

`mcp-registry-publish` is the GitHub environment named in the PAT-authentication workflow for publishing to the MCP Registry (in preview). When `MCP_GITHUB_TOKEN` is an organization token, it should be saved as an Environment secret on this environment, not as a plain repository secret. The job declares the environment so it can read the token; the environment's protection rules still have to be configured separately.

```yaml
jobs:
  publish:
    runs-on: ubuntu-latest
    environment: mcp-registry-publish
```